**Decision guide: handling a new idea while writing or building from a spec**

This guide applies the scope advice of the write-spec skill, part of Anthropic's product-management plugin in the GitHub repository anthropics/knowledge-work-plugins.

**Is the starting idea too big for one spec?** If so, the skill has Claude suggest breaking it into phases and spec the first phase. Claude is told to be opinionated about scope, because the skill holds that a tight, well-defined spec is better than an expansive vague one.

**Does the new item serve the original problem statement?** The skill recommends reviewing the spec against that statement and asking whether everything in it serves the problem.

**Is it a good idea that falls outside the scope?** The skill recommends creating a "parking lot", a place for good ideas that are not in scope.

**Is it going to be added anyway?** Then the skill's rule applies: any scope addition must come with a scope removal or a timeline extension.

**Has scope creep, the growth of a project beyond its spec, already begun?** The skill names five signs to look for. Stakeholders add requirements without removing anything. The launch date keeps moving, and nobody has explicitly re-scoped the work. The team is building features that no user asked for, with the excuse "while we're at it...". Additions described as "small" accumulate into a significantly larger project. Requirements keep getting added after the spec has been approved.